Oskar runs identity operations at an energy company. His script lists the groups that have Claude Code settings and matches them with the groups that currently exist, and it keeps flagging one ID from a team that was dissolved months ago. He wonders whether the list is broken.

It is working as designed. The list is `rbac_group_order`, returned by the Claude API's Get Claude Code Managed Settings Configuration endpoint, `GET /v1/organizations/claude_code/managed_settings/configuration`. It is an array of strings holding the ID of every role-based access control (RBAC) Group with settings, and deleted groups are included. The sequence carries meaning too, with the highest precedence first:

```json
"rbac_group_order": [
  "rbac_group_012rppKaSVsmTo6NqRDXQXNF"
]
```

His script should therefore expect IDs of deleted groups and keep the array's order when reporting precedence. The endpoint is in beta, limited to Claude Enterprise organizations, and requires `anthropic-beta: ce-claude-code-managed-settings-2026-10-06` on each request.